**I supervise a law school clinic and I'm looking at Claude for Legal. Someone mentioned that CourtListener, Descrybe and Courtroom5 all come with the clinic plugin. Did I hear that right?**

You did. In Anthropic's Claude for Legal repository (anthropics/claude-for-legal), all three connectors are in the default `.mcp.json` of the legal-clinic plugin, the file that lists the connectors a plugin ships with. Their reach elsewhere differs. CourtListener ships by default with four plugins: legal-clinic, ip-legal, litigation-legal and law-student. Descrybe comes with three: legal-clinic, ip-legal and law-student. Courtroom5 is listed for legal-clinic alone. The repository's CONNECTORS.md gives these pairings and points to each plugin's `.mcp.json` as the authoritative list.